**On-call reference: reading CMEK signals from the Claude API**

Use this card when a Claude Platform workspace with a customer-managed encryption key (CMEK) starts failing. The key is stored in your key management service (KMS), so most checks begin there.

| Signal | Meaning | First move |
| --- | --- | --- |
| Messages API 400, `cmek_key_disabled` | The workspace's key is disabled | Find out who disabled it and whether to re-enable it |
| Messages API 503, `cmek_key_unreachable` | Anthropic can't reach the key, for example in a KMS outage | Check KMS health and retry the requests |
| Organization webhook event (beta) after a key is disabled or access is removed | Someone disabled the key or removed Anthropic's access | Confirm that the change was intended |
| Organization webhook event (beta) when the key works again | The key is usable | Resend failed work |

**Allow for lag when dating the incident.** After Anthropic loses contact with the key, requests that store data under it might still succeed for up to 1 hour before failing. A disable or an access removal can likewise take up to 1 hour to apply. The first error may trail the cause, so search KMS history back at least that far.

**Don't read silence as health.** Webhook events require an organization that has organization webhooks, a beta feature of the Claude API, and in some cases an encryption key event might not arrive.

**If the company uses CMEK on Claude Enterprise too,** an unreachable key there affects chat and voice mode messages, which count among the requests that store data under the key.